**How to stop Claude asking before every email or calendar change**

Forwarding or sending an email, sending a Teams message, setting an automatic reply, and creating, editing, deleting or answering a calendar event all trigger a confirmation request in chat and Cowork. That is the default for a Microsoft 365 work or school account connected to Claude, outside "Automatically approve" mode. If you're on a Free, Pro, Max or Ultra plan and no longer want the repeated question for a given tool, pick the Always allow option for it. Team and Enterprise plans follow stricter, admin-dependent rules.